After an author releases a new version of a Claude Code plugin through their own marketplace (the catalog file that lists it), a user can fetch it on request. One command in the user's shell refreshes the catalog and brings in the newer copy, on the condition that the plugin's version has changed. For a plugin named `deploy-helper` in a marketplace named `your-marketplace`, that command is:

```bash
claude plugin update deploy-helper@your-marketplace
```